**The Slideworks plugin for Claude is just a connector, right?**

No, it has two parts. Under "What's included," the Claude marketplace listing for Slideworks shows a connector and a skill. The connector is named Slideworks, and it connects to `mcp.slideworks.io`. The skill is named `slideworks-deck`, and its description says that it builds consulting-grade PowerPoint slides and decks with the Slideworks connector. The two parts therefore work together: the connector links to the Slideworks address and, per the skill's description, picks curated layouts and renders them, while `slideworks-deck` is the skill that uses that connector to build the slides.